A metric for "refusals recovered by a backup model" will overcount if it looks only at usage records. On the Claude API with the server-side fallback beta, a turn that all models refused lists its attempts in `usage.iterations` just as a successful handover does, with `message` entries for declining models and then a `fallback_message` entry. Such a turn also has a `fallback` block in `content` per handover. The distinguishing value is `stop_reason` set to `refusal`, so count a recovery only when `fallback_message` is present and the stop reason is something else.